Code review at a board game publisher turns up a constant named `HEADER_VALUE = "TODO"` in the Go service meant to run a rules-explainer agent configured in the browser. The reviewer asks what belongs there and why anything is needed. An agent built in the Claude Console runs on Claude Managed Agents, and Managed Agents is in beta, as is the Console agent builder on every model. Beta headers give access to experimental features and new model capabilities before they become part of the standard API. The one required for Managed Agents is:

```
managed-agents-2026-04-01
```

The author replaces the placeholder with that exact string. The requirement belongs to the feature, which has beta status on both of its supported platforms, the Claude API and Claude Platform on AWS.